`secret config: entry <n> of <m> (ids sorted)` is an error that Claude Code's self-hosted Agent Proxy can show at start. It points to the faulty entry in the proxy's secrets file by position. Count the entries in id order, not in the order they are written in the file, to find entry `<n>`. Fix that entry, then restart the proxy.